**Building a nested model picker: what do I group on?**

*I'd like a dropdown with headers, all the Opus versions under one, and so on. Does Claude's API hand me that grouping?*

Yes, through the `line` field of the Models API, added on October 1, 2026. From that date `GET /v1/models` and `GET /v1/models/{model_id}` returned the model line that each model belongs to. Claude Opus 4.5 and Claude Opus 4.6, for example, both reported `opus`, so they would land under the same header without any parsing of their IDs.

Plan for one more case: `line` is `null` for a model that belongs to no line. Your picker needs somewhere to put those models.